**Getting a file ID for a CSV on the Claude API**

A request that refers to an uploaded file needs that file's ID, and the ID comes from uploading the file once through the Files API. In Python you supply three values in a tuple: the name, the raw bytes, and the media type `"text/csv"`. Anthropic's cost optimization cookbook, dated August 9, 2026, did this with the beta method `client.beta.files.upload` on an `anthropic.Anthropic()` client and reused the `id` on the response.

```python
uploaded = client.beta.files.upload(file=(filename, file_bytes, "text/csv"))
file_id = uploaded.id
```